A support-desk company in Berlin runs ticket-routing agents on self-hosted Claude Managed Agents. The team wants the daily safety review to happen at six in the local morning, and it is tired of converting timestamps in alert emails.

Risk detection runs its first check when an administrator turns the feature on. From then on, the check repeats daily, by default at 6:00 AM UTC, and only one check runs at a time.

The setting `console.timezone` (environment variable `CMA_CONSOLE__TIMEZONE`, default `UTC`) covers both wishes. It takes an IANA time zone and applies it to the daily check and to the times shown in emails:

```
console:
  timezone: Europe/Berlin
```

If the settings file already has a `console` section, the key goes into it. On Docker Compose and Kubernetes, use the file instead of the variable, then apply the change.